**`mcp-client-2026-11-21` beta header**

`mcp-client-2026-11-21` is the beta header for images in MCP (Model Context Protocol) tool results, which version 2.23.0 of the Anthropic Python SDK added on 2026-12-18. It is sent in place of earlier MCP beta headers. With that release, the items of `mcp_tool_result` content in the beta types became text or image blocks. Python code written on the assumption that every item is text needs to check each item's type.